**Q: Which part of the GL Reconciler agent opens the custodian statements, and what can it do with them?**

The `reader` does. Anthropic's GL Reconciler managed-agent template, in the anthropics/financial-services repository, has a security table with three tiers: `reader`, orchestrator and `resolver`. Of those three, the `reader` alone touches untrusted documents, meaning the counterparty and custodian statements written by outsiders. Its capabilities are narrow. It has only two tools, `Read` and `Grep`, and it has no connectors. The write tools belong to the `resolver`, and the read-only general ledger and subledger MCP connections belong to the orchestrator. Neither of those tiers touches the untrusted documents.